Code execution usage has no model value, which affects scripts that print Claude token totals by model. In the beta Usage and Cost Analytics API, any row lacking a value for a grouped dimension carries `null` there. This Python SDK loop handles the case by substituting a label when `row.group.model` is empty after grouping by `model`:

```python
import anthropic

client = anthropic.Anthropic()

rows = client.beta.organization.analytics.usage.list(
    starting_at="2026-09-01T00:00:00Z",
    ending_at="2026-09-08T00:00:00Z",
    group_by=["model"],
)

for row in rows:
    name = row.group.model or "no model"
    print(f"{name}: {row.usage.total_tokens}")
```